Mei keeps her code in working folders attached to a bare git repository. She asks Claude Code to look over a branch for vulnerabilities before a release and meets two pauses she hasn't seen before: Claude Code asks before starting the review, and a skill's built-in git step halts until she approves it.

Both come from Claude Code 2.1.323 (November 12, 2026). That release changed `/security-review` to ask before Claude runs it. It also changed skills' inline git commands, the git commands written directly into a skill, to stop in bare-repository worktrees and similar folders until the user allows them. This was reported as applying outside auto mode and bypass.

Mei uses neither of those modes, and her folder is a bare-repository worktree, so she gets the prompts. She approves `/security-review` and allows the git commands, and the work continues.